**How much of a plugin loads when a path check fails**

A Claude Code plugin can lose one component or everything, depending on which path the operating system failed to report on. Losing the check on the plugin's own directory means none of the plugin loads. Losing it on a default component location, for instance `monitors/monitors.json`, a root-level `SKILL.md` or the `skills/` folder, leaves the remaining components working. In both cases the existence check returned some error besides "not found", and Claude Code reports it as `path couldn't be checked`.